**First thing to check when Claude's overlays are shifted**

*Boxes from Claude sit up and to the left of the real objects. Photos are 1400×1050, standard-tier model. My resize check says they fit.*

See whether that check counts visual tokens or only compares side lengths. Overlooking a resize triggered by the token limit is the most common cause of misaligned coordinates from Claude. Your photos pass the standard tier's 1,568 px edge limit, but their cost is `⌈1400 / 28⌉ × ⌈1050 / 28⌉`, or 50 × 38 = 1,900 visual tokens. That exceeds the 1,568-token budget, so Claude shrinks them and reports positions in the smaller image. Fix it by resizing the photos yourself to the size Claude processes before upload, or by rescaling the returned coordinates to 1400×1050.